**Q: I need a target list for a single promotion next week. I assume mailchimp-audience-architecture is the skill to use, since it deals with audiences?**

That skill is aimed at a different job. In the Mailchimp Skills – Automations.app plugin from the Claude marketplace, `mailchimp-audience-architecture` is meant for durable contact organization, and its listing says to choose it for that "rather than a one-off target list." It designs the structure that holds your Mailchimp contacts: audiences, tags, groups and merge fields. The two situations it serves are a new setup and a consolidation. A list for one promotion is the one-off case that the listing steers away from this skill.